One saved model output, scored twice, should ideally get the same result both times in a Claude Platform eval. If it passes on the first run and fails on the second, the model did not cause the difference, since the output never changed. The scoring step did. That extra noise is grader variance, and it adds to the variance that comes from the model. A grader that is not deterministic needs this variance measured and reported.